Sailing clubs pay a small fee for passage plans that an agent assembles from tide and weather research. The solo developer behind the service, working in Python, wants each plan to stop taking on new work at five dollars.

A session budget in Claude Managed Agents (beta) does this. It is passed as `budget` when the session is created, and its `amount` counts US cents, so five dollars is `"500"`:

```python
session = client.beta.sessions.create(
    agent=agent.id,
    environment_id=environment.id,
    budget={
        "type": "limit",
        "max_list_cost": {"amount": "500", "currency": "USD"},
    },
)
```

Writing `"5"` would set a cap of five cents. The platform prices the session's consumption at public list rates and stops issuing new model requests once that total reaches $5. The request in flight at that moment still completes, so the final figure can land a fraction past the cap.